# Design Note: Scoping a Tools-Only MCP Server

**Goal.** Build a Model Context Protocol (MCP) server on specification 2026-07-28 that exposes tools and little else.

**What cannot be dropped.** Three components are mandatory for all implementations. The Base Protocol supplies the core JSON-RPC message types. Versioning and Compatibility handles negotiation of protocol versions and extensions, plus interoperability with earlier revisions. Message Patterns comprise request and response, multi round-trip requests (MRTR), and subscribe and notify.

**What is optional.** The other components MAY be implemented according to need:

| Component | Contents | Plan |
| - | - | - |
| Server Features | Resources, prompts, tools | Tools only |
| Authorization | Framework for HTTP-based transports | Decide once the transport is chosen |
| Utilities | Argument completion, pagination and similar concerns | Add when needed |
| Client Features | Elicitation | Provided by clients |

**Result types.** Every `result` object the server returns carries a `resultType` string, which the client uses to decide how to parse it. A tool call that finishes returns `"complete"` with the final content. When more information is needed to process a request, the server returns `"input_required"` with an `InputRequiredResult` object that describes what is missing.

**Rejected idea: a private result type.** Sending an ad hoc value such as `"partial"` was considered and dropped. Additional `ResultType` values come from extensions, and the supported set MUST consist of the core values plus those of supported extensions advertised via capabilities. A client MUST regard any value it does not recognize as invalid, so the server will send only the two core values.